**Token counting is not attributed to individual developers**

Counting tokens falls outside per-developer AWS cost attribution in the Claude apps gateway. Even when `assume_role` sets `session_name: email` or `session_name: sub` so that model requests carry each developer's own session, the calls that count tokens are not recorded under a developer's name. The same holds for the one-token request the gateway falls back on when counting isn't possible. AWS lists both under a shared session called `claude-apps-gateway`.